**Keeping a human collaborator informed**

In pair programming, the person needs to follow along as the agent works. Claude Fable 5.1 can be asked for three things: a one-line statement of intent before it begins, brief notes during the work, and a self-contained recap of findings, actions and next steps. If updates remain too sparse after confirming that the client receives them and removing instructions that suppress narration, spell out the timing and content of updates in a short system prompt line.